**`user_profile_ids` in `anthropic_beta_external_storages`**

`user_profile_ids` is an optional List of String argument of the `anthropic_beta_external_storages` data source in the Anthropic Terraform provider. It restricts results to External Storage bound to one of the listed user profile IDs, which take the form `uprof_...`. The list holds at most 10 entries, and repeats count toward that limit. An empty entry matches storage bound to no user profile, whereas an empty list matches nothing.

```hcl
data "anthropic_beta_external_storages" "by_profile" {
  user_profile_ids = ["uprof_..."]
}
```